Under external knowledge restriction, the prompt explicitly instructs Claude to use only information from the provided documents and not its general knowledge. A request for a press release, for instance, can specify that it be drafted "using only information from these product briefs and market reports." This advanced technique reduces hallucinations, meaning output that is factually incorrect or inconsistent with the context, although it cannot eliminate them entirely.